**`ant` setup for Anthropic-managed Google Cloud in three steps**

`ant` (1.43.0 or later) connects to Claude Models on Google Cloud (Anthropic managed) after three steps: name the project and workspace, sign in to Google, and check the result.

```bash
export ANTHROPIC_GOOGLE_CLOUD_PROJECT=inventory-tools
export ANTHROPIC_GOOGLE_CLOUD_WORKSPACE_ID=wrkspc_...
gcloud auth application-default login
ant auth status
```

The last command should show `Google Cloud` as the active credential. The flags `--google-cloud-project` and `--google-cloud-workspace-id` can stand in for the two exported variables. `ant auth login` doesn't apply on this platform.